**Q: I keep seeing "memory stores" mentioned and I'm writing Go. What's the entry point in Anthropic's SDK, and how is it organized?**

Start at `client.Beta.MemoryStores`, the beta service for memory stores in the Anthropic Go SDK. It has six methods. `New` sends POST /v1/memory_stores, and `List` sends GET /v1/memory_stores. `Get` sends GET /v1/memory_stores/{memory_store_id}, and `Update` sends POST to that same path. `Delete` and `Archive` complete the set.

Two sub-services hang off it. `client.Beta.MemoryStores.Memories` manages the individual memories inside a store, and `client.Beta.MemoryStores.MemoryVersions` handles memory versions. Use the top-level service for the store itself, and use a sub-service for memories or their versions.